Whichever way you use Claude through a Google Cloud project, your code relies on the Anthropic SDK for your language. What differs is the client. Code for the offering that Google operates, Claude Models on Google Cloud (Google managed), uses a client named with `Vertex`, like `AnthropicVertex`. Code for the one that Anthropic operates, Claude Models on Google Cloud (Anthropic managed), uses a client named with `GoogleCloud`, like `AnthropicGoogleCloud`. When searching Go files, look for the lowercase spellings `vertex` and `googlecloud`.